Finishing on the old model is one of two ways to rescue an in-progress conversation during a Claude Opus 5.6 migration, and it means leaving the migration changes out of that conversation. The other way moves ahead and asks the Claude API to drop the failing thinking blocks. Both apply when a conversation already has, or needs, an edit that can't be avoided, such as a modified tool definition, and that edit would fail the Claude Opus 5.6 prefix check on content before resent thinking blocks.